**Adding a capability to an existing Claude agent (Python)**

An agent that can only create events has no means of spotting a scheduling conflict. Extending it on the Claude API takes another definition, with its own `name`, `description` and `input_schema`, alongside the first. Below, `tools` already contains the `create_calendar_event` definition, and a lookup tool with a required `date` string joins it so that `claude-opus-5-6` can read the day's schedule first. All capabilities travel together in that single `tools` array.

```python
tools.append(
    {
        "name": "list_calendar_events",
        "description": "List all calendar events on a given date.",
        "input_schema": {
            "type": "object",
            "properties": {"date": {"type": "string", "format": "date"}},
            "required": ["date"],
        },
    }
)
```